**We were about to build our own Slack bot on the Claude API. Isn't Claude Tag basically that?**

They differ in who builds and runs it. A Slack bot on the Claude API is software your team writes and hosts. It calls the API with your key, holds its own Slack tokens, and has whatever tools and memory you code into it. Claude Tag is Anthropic's hosted Slack app, and it covers the parts you would otherwise build: hosting (a Claude Code session per thread), credentials (admin-granted connections to your tools), customization (custom instructions, channel memory and routines), and governance and billing (access controls and spend limits in claude.ai admin settings, with usage billed to the organization's usage balance).